Claude Desktop is the app that puts Claude's capabilities directly on a person's computer so that Claude fits into their everyday workflow. It runs on macOS, Windows, and Linux, and the Linux version is in beta. The features a user gets depend on the plan. Chat works on every plan: Free, Pro, Max, Ultra, Team, and Enterprise. Claude Cowork, the feature for handing off multi-step tasks, is limited to the paid plans, so a Free account has Chat in the desktop app but not Cowork.